**My cached content answers only half the question**

*People ask things like "what does this product do, and what plans is it on?" I have the description ready, but prices live in another system. What's the approach?*

Send what you have and let a tool fetch the rest. With the Claude Messages API, put the product description in the user message as a `search_result` block, next to the question, and define a custom tool such as `search_knowledge_base`. When Claude calls the tool for pricing, return the plan details as another `search_result` inside the `tool_result`. With citations enabled on both blocks, a supported model such as `claude-opus-5-6` can answer both parts and cite the description for one and the pricing page for the other. This pattern needs the Messages API, because Managed Agents accepts search results only in tool results.